**Checklist: before changing the model ID in a request that sets effort**

Effort is the Claude Platform parameter that sets how many tokens Claude spends on a response. A new model ID can change how that setting behaves, so confirm these points first.

1. **Does the target model accept effort?** The supported IDs are `claude-fable-5-2`, `claude-mythos-5-2`, `claude-fable-5-1`, `claude-mythos-5-1`, `claude-fable-5`, `claude-mythos-5`, `claude-mythos-preview`, `claude-opus-5-6`, `claude-opus-5-5`, `claude-opus-5`, `claude-sonnet-5-6`, `claude-sonnet-5-5`, `claude-sonnet-5`, `claude-haiku-5-5`, `claude-opus-4-8`, `claude-opus-4-7`, `claude-opus-4-6`, `claude-sonnet-4-6` and `claude-opus-4-5-20251101`.

2. **Does it accept the level in the request?** Both `max` and `xhigh` work on Claude 4.7 and later models. Outside that group, only Claude Mythos Preview, Claude Opus 4.6 and Claude Sonnet 4.6 take `max`, and none of the three takes `xhigh`.

3. **Will the default shift?** A Messages API request with no effort value runs at `medium` on Claude Opus 5.6, Claude Opus 5.5, Claude Sonnet 5.6 and Claude Haiku 5.5, and at `high` on every other supporting model. Naming the default explicitly gives the same behavior as leaving it out.

4. **Is the target Claude Opus 5.6?** Retest the level. A given level produces a different amount of thinking than it did on Claude Opus 5.5, and the default sits one level below that of Claude Opus 5 and earlier Opus models.

5. **Is the platform changing too?** Effort is stable on the Claude API, Amazon Bedrock, Amazon Bedrock (bedrock-runtime), Claude Platform on AWS, Microsoft Foundry, and Claude Models on Google Cloud in both its Anthropic managed and Google managed forms. The feature is eligible for zero data retention (ZDR), though restrictions apply to Covered Models.